A developer at a car-rental company runs a managed Kubernetes cluster. Looking at the fleet MCP server's Service, she notices that its IP address falls outside the usual private ranges, and she is about to point Claude's route at that Service.

This matters for MCP tunnels on Claude Platform (research preview), which apply upstream IP validation. Some managed Kubernetes distributions allocate the Service CIDR, the address block for Services, outside the standard private ranges. On such a cluster, routes that target in-cluster Services call for an extra setting: she adds `gateway.config.upstream.allowed_ips` to the Anthropic Helm chart's `values.yaml`. It belongs in the same file as `gateway.config.routes`, where each upstream MCP server is mapped to its address.